**Questions and answers: agents in everyday work on monday.com**

*Did monday.com's purpose change when it rebuilt its platform around Claude?*
monday's team frames the rebuild as an extension, under the lesson "build on what already works." The company has long described itself as the place where people team up to drive business outcomes. By the team's account in Anthropic's August 20, 2026 article, people still come to monday to reach their goals; the difference is that some team members beside them are now agents.

*What does monday.com say decides whether agents get adopted?*
The team says trust counts as much as capability. It argues that product-market fit rests on users' confidence and their preparedness to let agents into how work actually gets done. Whether agents leave pilot programs for production, the team holds, is determined by governance, permissions, transparency, and reliability.

*Which customer does the article profile?*
It profiles Cooke, a family seafood business founded in Blacks Harbour, New Brunswick, in 1985. The article says Cooke started at one farm site with 5,000 salmon and has become the world's largest family-owned seafood company, operating in 16 countries.

*What routine work has Claude taken on at Cooke?*
One example is contract upkeep. Across 130 contracts, Claude automates the reporting and data prep that keep Cooke's lifecycle workflows accurate. Before, that upkeep was tedious and manual.